`access` sets the mode in which a memory store is mounted in a Managed Agents session (beta Claude API). The field is optional and accepts two values, `read_write` and `read_only`, with `read_write` as the default. Under `read_only`, the store is mounted as a read-only filesystem in the session. On a `memory_store` resource it looks like this:

```json
"access": "read_only"
```